**Project instructions**, the Claude Code setting that chooses between `CLAUDE.md` and `AGENTS.md`, is missing from `/config` in three situations, and in each Claude reads `CLAUDE.md` files only. The first is a version before v2.1.277. The second is having disabled, with `/plugin`, the built-in plugin that reads `AGENTS.md`. The third, in some cases, is the first session after upgrading from v2.1.276 or earlier; `AGENTS.md` is read from the next session on. To supply the file anyway, import it from a `CLAUDE.md`:

```markdown
@AGENTS.md
```